A product manager hears that a troubleshooting helper is now called like a function and assumes the slowness and upkeep are gone. He asks what problems remain.

The as-tool plan for the support-desk example in Anthropic's anthropics/single-agent-loop-kit repository, written for a run on 2026-10-09, names three things that calling the `diagnostics` subagent as a tool does not fix.

First, the subagent still has its own prompt, its own owner and its own evals. Second, each call still hands back a summary, and summaries lose detail. Third, each call is a nested model loop, meaning a model loop running inside the main agent's call, which adds latency, and it still reads the whole 900-line device log.

The plan marks these as items to revisit and gives the next model upgrade as an example of when to do so.